A biotech founder is eager for an enrollment number and tries to jump to the statistics before the intervention details of her protocol have been drafted.

Step 4 of the clinical-trial-protocol skill in Anthropic's life-sciences repository tells Claude to start with a check. Claude is to read `waypoints/02_protocol_metadata.json` and verify that `step_3_status` is "completed", that `waypoints/02_protocol_foundation.md` (Sections 1-5) exists, and that `waypoints/03_protocol_intervention.md` (Sections 6-7) exists. If Step 3 is not complete, the skill has Claude show this error and exit:

```
Error: Step 3 must be completed before Phase 4.
Phase 3 status: [current status]

Please complete Step 3 first to generate intervention details (Sections 6-7).
```

Her fix is to finish Step 3. Once the check passes, Step 4 proceeds to the sample size calculation.